Lucía maintains internal tools at a company whose product team plans releases in a system that the legal team's new scanner doesn't list. She needs to know which files to change.

Launch Radar, the Claude Managed Agent template in anthropics/claude-for-legal, ships with support for Jira, Linear and Asana. It reaches a tracker through an MCP server, the connector identified by a URL. To point it at a tracker, the user edits `mcp_servers` in two files, `agent.yaml` and `subagents/tracker-reader.yaml`, and sets the tracker's MCP URL. A team that uses only one of the three listed trackers drops the other two.

Lucía's case takes one more step. For a tracker outside that list, she swaps in the MCP that her company does use and updates the system prompt of `tracker-reader`, the worker that reads the tickets, accordingly.